**Q: I heard the knowledge-wiki quickstart costs about $16 to run. So I can budget $16 for the `standard` tier too?**

No. The $16 figure belongs to the recorded `core` run only. That run took 23 minutes and cost about $16 at list price, with Claude Haiku 5.5 for the agents that read, Claude Sonnet 5.5 for the lead agent and the raw-documents baseline, and thinking at the platform's default.

`core` is the only tier of the quickstart (in anthropics/claude-quickstarts) that was recorded, so no figure exists for `standard`, `quickstart`, `mini` or `full`. Even on `core`, your run will vary with model choice and API pricing at the time. For whichever tier you choose, the notebook prints its own list-price estimate before the build.